**The minimal manifest practice**

"Minimal manifest" is a best practice in Anthropic's plugin-structure skill. It concerns `plugin.json`, the manifest that holds a Claude Code plugin's metadata and configuration, and it advises keeping that file lean. The skill gives three ways to do so: specify custom paths only when necessary, rely on auto-discovery (Claude Code's automatic scan of default locations) for standard layouts, and use inline configuration only for simple cases.